**Q: Could someone give me an old-to-new table for the names that `mypy` stopped recognising once `anthropic` went to 1.x?**

These renames come with version 1.x of the `anthropic` Python SDK, and each one breaks 0.x code until it is edited:

| 0.x | 1.x |
|---|---|
| `BetaBase64PDFBlockParam` | `BetaRequestDocumentBlockParam` |
| `READ_MAX_BYTES` | `DEFAULT_MAX_FILE_BYTES` |
| `body=bytes` (passing raw bytes as `body=`) | `content=` |
| `Transport`, `AsyncTransport`, `ProxiesTypes` | the `httpx2` names |

The last row follows from the SDK's HTTP layer moving from `httpx` to its maintained fork `httpx2`. If fixing it means your code now imports `httpx2`, declare `httpx2>=2.0` in your dependencies. After the edits, run `mypy` again: nearly every missed call site appears as a type error on 1.x.